**Q: So here's my setup: the browser executor can't read my filesystem at all. Can the `file_upload` tool in the Claude platform's beta Messages API still attach files?**

That case is what `document_ids` is for. `BetaBrowserFileUploadInput` offers two ways to name files. `paths` holds file paths on the browser executor's filesystem. `document_ids` holds references to files the harness has staged, for deployments where the browser executor cannot read the caller's filesystem. Both fields are optional arrays of strings with a minimum of 1 item, so an empty array is not valid, and at least one of the two is required.

```json
{
  "target": { "type": "ref", "ref": "ref_7" },
  "document_ids": ["<document reference>"]
}
```